**Q: We already set `context_management` on all our Claude API calls. I was going to add the new on-demand summarize option to one of those calls. Any conflict?**

Yes, those two must not share a request. On-demand compaction (beta `compact-2026-09-04`) is triggered by sending the `compaction` field, which asks the API to summarize the messages in that request into a signed `compaction` block:

```json
"compaction": {"type": "summarize"}
```

Do not send that field and `context_management` in the same request. If a shared request builder adds `context_management` to every call, give the compaction call its own path that leaves it out.